**Q: As I read it, `/ip-legal:fto-triage` can mention a PTAB proceeding against a patent but won't say whether the patent is valid. Do I have that right?**

You do. The freedom-to-operate triage skill in Anthropic's claude-for-legal ip-legal plugin states that it does not adjudicate validity. It may note known proceedings before the PTAB (the Patent Trial and Appeal Board), but it does not opine on novelty, obviousness, § 112, § 101, or enablement.

What the PTAB said about a claim's scope or validity appears among the skill's examples of open questions, which a real freedom-to-operate study would answer.